An empty or invalid value where nested data was expected, with no error to flag it, can come from a schema that points back to its own root. On Claude Mythos Preview and models numbered 5.5 or lower, such as Claude Fable 5.2, structured outputs requests with that construct pass, but Claude is unable to nest a value at the referring spot. The construct is the root-schema reference `"$ref": "#"` placed outside `$defs` and `definitions`.